The "Contacts" tab is the import-ready sheet in the XLSX workbook produced by tres-export-3rd-party-contacts, a skill in the TRES Finance plugin for Claude Code. Its layout matches the TRES contacts import template exactly. That template has three columns: Contact Name, Contact Address and Contact Tag. A new row looks like this:

| Contact Name | Contact Address | Contact Tag |
|---|---|---|
| *(blank)* | 0xABC... | *(blank)* |